**Runbook: tightening spend while scheduled sessions are in flight**

*Trigger:* a Claude Managed Agents scheduled deployment (beta, `managed-agents-2026-04-01`) costs more per run than intended. Such a deployment opens a new session whenever its cron schedule fires, so both future and current sessions need attention.

**Step 1. Set the cap for future runs.** Update the deployment with a new `budget`, for example `{"type": "limit", "max_list_cost": {"amount": "300", "currency": "USD"}}`, where `"300"` is cents, or $3. This works even if the deployment was created without a budget, since the field is accepted on update as well as create. Session budgets follow different update rules.

**Step 2. Do not assume the problem is contained.** The new value starts with the next fired session. Anything already running still has the cap that it was created with.

**Step 3. Find the sessions that the deployment started.** Each trigger attempt leaves a deployment run record (`drun_` prefix). With the Python SDK:

```python
for run in client.beta.deployment_runs.list(deployment_id=deployment.id):
    print(run.created_at, run.session_id or run.error.type)
```

A line that ends in a session ID is a successful run, and that session can be followed through the event stream or webhooks. A line that ends in an error type is an attempt whose session creation was rejected, so it has no session to adjust. Adding `has_error=True` to the call isolates those failures and exposes `run.error.type` and `run.error.message`.

**Step 4. Adjust running sessions one by one.** Their caps change only through each session's own update.

**Step 5. Roll back when the cause is fixed.** Update the deployment to the earlier amount, or send `budget: null` to clear the cap. Clearing is reversible, because a budget can be added again later. The rollback also applies only from the next firing.